`OnlyThisStacksAnthropicRoles` and `NoAnthropicRoleUnderAPath` are two `Deny` statements in the bucket policy of Anthropic's Enterprise Frontier Safeguards (EFS) CloudFormation template for a customer-held S3 bucket. Both deny `s3:*` on the bucket and its objects. Together they refuse IAM roles named `anthropic-efs-*`, sparing only roles in the bucket's own AWS account that have no path and match `anthropic-efs-${RoleDigest}-*`, where RoleDigest is the 20-character parameter that makes the stack's role names its own. The first statement's condition reads:

```yaml
Condition:
  ArnLike:
    aws:PrincipalArn: {"Fn::Sub": "arn:${AWS::Partition}:iam::*:role/anthropic-efs-*"}
  ArnNotLike:
    aws:PrincipalArn: {"Fn::Sub": "arn:${AWS::Partition}:iam::${AWS::AccountId}:role/anthropic-efs-${RoleDigest}-*"}
```